**Running a Claude skill on demand**

Claude opens a skill, a set of written instructions, when a job matches it. A person who also wants to start the skill at a moment of their choosing can ask Claude to attach a slash command or a brief phrase to it and to state precisely what should be typed. Claude Academy's AI Fluency for Scientists (beta) course calls this command or phrase a trigger and treats it as an optional step.